Claude Duet setup begins with the invitation email that waitlisted users receive. Open that email on your phone and follow the steps for iPhone or Android. Use the Apple or Google account linked to the email address you gave on the waitlist, since access is tied to that address. Then open Claude Duet and sign in with your Claude account. After you accept the invitation, the app can take a few minutes to become available. This research preview requires a Pro, Max, or Ultra plan.